A workspace's CMEK key (customer-managed encryption keys, an AWS KMS key you provide) on Claude Platform on AWS is fixed from the moment it is attached. You can't take it off the workspace, and you can't put a different key in its place. Attachment has a second lasting effect: if Access Transparency was not yet on for that workspace, it gets turned on, and Access Transparency has no way to be turned back off.